# Decision guide: where to look for a Claude schema enforcement failure

Claude models later than Claude 5.5 can report `schema_enforcement_failed` when a structured outputs response doesn't match its JSON schema. How the failure reaches your code depends on the platform or feature in use, so choose the check that fits.

| If you use | What you receive |
|---|---|
| A request with none of the exceptions below | A 200 status, `stop_reason: "schema_enforcement_failed"` and `stop_details` of `null` |
| A stream with none of the exceptions below | The stop reason in the `message_delta` event |
| Amazon Bedrock | A 400 error, or a stream that ends with an error |
| Message threads | A failed response that can stay in the thread |
| Batch results | The result type `succeeded` |
| OpenAI SDK compatibility | `finish_reason` of `length` |

**In the ordinary case,** inspect the stop reason, because the failure isn't an error. The empty `stop_details` appears as `None` in Python, `nil` in Ruby and `Optional.empty()` in Java.

**On Amazon Bedrock,** handle errors. For JSON outputs, the 400 error says that "the response could not be completed to match the schema." An error on a stream might not give the reason.

**With message threads,** start a new thread that omits the failed response. A stream that has already sent part of a strict tool call (a call to a tool marked `strict: true`) ends with an `error` event.

**With batches,** don't take `succeeded` as proof that the output matches the schema.

**With OpenAI SDK compatibility,** remember that `length` is also the value at the token limit, so it doesn't separate the two causes.